Claude's computer use tool follows standard tool use pricing. On top of the definition overhead, screenshot and zoom images returned in tool results are billed as image input, and tool execution results sent back to Claude consume tokens. Bash or text editor tools used alongside it have token costs of their own. The `usage` field of a response gives the exact count for that request, while the token counting endpoint provides an estimate beforehand.